**From single calls to agents: what testing requires**

Anthropic's December 14, 2026 article "Don't let infrastructure slow down your agent build" separates three kinds of LLM application by how they can be tested. A single call is checked by comparing its output with an expected output. A workflow follows a path set in code, so each of its steps can be checked in that same way. An agent acts on systems over many steps, and a test of it therefore needs tools to call, data behind those tools, and a way to check what changed.

Software teams tend to begin with something close to this. They already have readable code, a place to run, and tests that show whether the work is right. Anthropic thinks this is part of the reason software engineering dominates agent use, since most enterprise teams start without those assets.

The article's author, Alexander Bricken, calls an agent production-ready when three conditions hold. It reaches systems through one governed route, it records a transcript of every run, and it has quality eval results on realistic business data.

Both the production-ready agent and its evals depend on seven pieces of infrastructure:

1. Backend access and capacity
2. A test case schema and data intake
3. An MCP gateway
4. An agent runtime
5. An observability platform
6. An evaluation harness
7. An agent release CI/CD pipeline

Security, governance and compliance requirements apply as well. The article does not cover them in depth, because most enterprises settle them when they first adopt Claude, not when they build a particular agent.